**What does an idle queue look like in the stats response?**

*Writing a parser for our dashboard before any self-hosted Managed Agents workers are up. Need the path and a sample payload.*

Request `GET /v1/environments/{environment_id}/work/stats`, which reports the queue state of one self-hosted Claude Managed Agents environment (beta, header `managed-agents-2026-04-01`). With nothing queued and no worker having polled recently, the body is:

```json
{
  "type": "work_queue_stats",
  "depth": 0,
  "pending": 0,
  "oldest_queued_at": null,
  "workers_polling": 0
}
```

Here `depth` counts unclaimed items, `pending` counts items claimed but not yet acknowledged, and `workers_polling` counts workers that polled in the last 30 seconds. Your parser should accept `null` for `oldest_queued_at`, which otherwise holds a timestamp.